**What does the replacement operator need, and what do I store afterward?**

*Our Linked billing operator was archived, and customers are already unlinked in the Console. Can I keep the old connection IDs once a new account is in?*

No, those get replaced. For Linked billing (beta), continue like this:

1. Create another service account and its federation rule, which lets your back end call the Claude API as that account. It must be a member of the app's default workspace.
2. On **Client authentication**, click **Change** under **Operator service account**, select it, and click **Change service account**.
3. Make your back end authenticate as it, and wait a few minutes.
4. Have each customer link again with their existing user profile.
5. Store the new connection ID and OAuth tokens in place of the earlier ones.